# Worked example: clearing two Claude Code installations from a Mac

Priya wants Claude Code entirely off her MacBook. She remembers installing the latest Homebrew cask, so she removes that one:

```bash
brew uninstall --cask claude-code@latest
```

Had she installed the stable cask, the command would have been `brew uninstall --cask claude-code`.

Typing `claude` still launches the program. That usually points to a second installation or an old installer's shell alias, and in her case it is a native installation from months earlier. Its binary and version files go next, with the same commands that apply on Linux and WSL:

```bash
rm -f ~/.local/bin/claude
rm -rf ~/.local/share/claude
```

In `~/.zshrc` she finds the comment `# Added by Claude Code's installer`. She deletes it along with the `PATH` line below it, then checks her other shell startup files for the same comment.

Before touching configuration, Priya lists what else writes to `~/.claude/`: the VS Code extension, the JetBrains plugin, and the Desktop app. She has the extension and the Desktop app. Either would recreate the directory on its next run, so she uninstalls both first.

The last step costs her all settings, allowed tools, MCP server configurations, and session history, which she accepts. She clears the user settings and state:

```bash
rm -rf ~/.claude
rm ~/.claude.json
```

Then she changes into her project directory and removes the project-specific files:

```bash
rm -rf .claude
rm -f .mcp.json
```